Root ownership of the `agent-identity` directory is part of giving a Docker Compose deployment of self-hosted Claude Managed Agents its agent identity signing key, the key used to sign tokens that name agents. Run the command from the directory that holds `agent-identity`:

```bash
sudo chown -R root:root agent-identity
```

Two setups skip this step: Docker Desktop on macOS and rootless Docker.